**Q: When a member clicks "Always allow" on a skill from a connector, what gets saved, and under whose key? We have CMEK on Claude Enterprise.**

Anthropic saves that choice for the user, together with the connector's ID and the skill's name and version. The record is encrypted with Anthropic's key, outside your customer-managed encryption keys (CMEK). Selecting **Always allow** lets Claude load the skill, and it's available when skills from connectors are on.

Once an owner turns on skills from connectors, Anthropic also caches each connector's list of skills under its own key. That list holds each skill's frontmatter, such as its name and description, plus the paths, sizes, and hashes of its files.